Three tunnel clients is the ceiling across every install of one Claude Enterprise MCP tunnel. A second Helm install uses the same tunnel ID, domain, and routes in its `values.yaml`, and it needs a replica count that respects the ceiling. If the first install runs the default of 2, the second has room for 1. The key to add is `gateway.replicaCount`:

```yaml
gateway:
  replicaCount: 1
```